An automated test for a restaurant chain's review-analysis agent checks that Claude Sonnet 5.5 says something between tool calls. It passes on some steps and fails on others, where it finds an empty block in place of a comment.

Note length explains the difference. Between tool calls, Claude Sonnet 5.5 writes user-facing notes about what it just found and what it's doing next. A short remark stays a `text` block. A note that runs longer than a sentence or two is returned as a progress-update `thinking` block, and at the default `thinking.display` that block's text is empty.

The test should therefore read the response by block type and accept either form. To get a summary in the longer blocks under adaptive thinking, set `display` to `"updates"` and send the `thinking-display-updates-2026-08-18` beta in the `anthropic-beta` header.